The two values of `scheduler.sandbox_claim` favor different goals on a self-hosted Claude Managed Agents server. `immediate`, the default, lets a worker start a session's sandbox as soon as the session is created, which gives the first tool call its shortest wait. `tool_call` lets the worker start it at the session's first tool call that needs the sandbox, so a session with no such call uses no sandbox. The environment variable is `CMA_SCHEDULER__SANDBOX_CLAIM`.